Five numbers bound the size of a Zoom Team Chat chatbot card: 4,096, 40, 256, 100 and 5. In that order they are the maximum characters of message text, the maximum characters of button text, the maximum characters for a field key and separately for a field value, the most options in a dropdown, and the most buttons per message. These limits are listed in `message-cards.md`, a reference file in the team-chat skill of the partner-built Zoom plugin in the GitHub repository anthropics/knowledge-work-plugins.